The `mail` section of the settings file controls email from risk detection, which flags risky sessions in self-hosted Claude Managed Agents. Messages go out when a daily check finds new high-risk sessions and when risk detection pauses an agent. To stop email for one person, an administrator removes that address from `mail.recipients` and applies the change. Don't empty the list, because the server won't start that way. Ending all email means removing the `mail` section itself.